**One Python expression for check-then-schedule requests**

A request such as "check Monday, then book a planning session" may take several tool calls before Claude has an answer to print. In the Anthropic Python SDK, a single expression covers the whole exchange: pass `model`, `max_tokens`, the `@beta_tool` functions and `messages` to the beta tool runner, then wait for the last message. The code prints it by filtering `final_message.content` for `block.type == "text"`. The call that drives the loop to its end and yields that message is `.until_done()`.

```python
final_message = client.beta.messages.tool_runner(
    model="claude-opus-5-6",
    max_tokens=1024,
    tools=[create_calendar_event, list_calendar_events],
    messages=[{
        "role": "user",
        "content": "Check what I have on Monday, March 30, 2026, then schedule a one-hour planning session that day that avoids any conflicts.",
    }],
).until_done()

for block in final_message.content:
    if block.type == "text":
        print(block.text)
```